Léa, a freelance web developer in Lyon, uses Claude Code inside VS Code and often dictates her prompts. Two things bothered her: asking about consumption produced only a line of plain text about session cost, and dictation ignored the language preference she had saved for Claude Code.

Claude Code 2.1.120 changed both behaviors in the VS Code extension. Typing `/usage` now opens the native Account & Usage dialog instead of returning plain-text session cost. Voice dictation began respecting the `language` setting stored in `~/.claude/settings.json`, the settings file in her home directory.

After updating to 2.1.120 or later, Léa types `/usage` to bring up the dialog. For dictation, she opens `~/.claude/settings.json` and checks that `language` holds the language she speaks, because that is the setting the extension's dictation follows.